**Teaching this stuff is one thing, but how do I grade it? Does Claude Academy cover assessing whether students are fluent with AI?**

Yes, the Teaching AI Fluency course on Claude Academy covers assessment. The lesson that follows "The Description-Discernment loop" is about how to assess AI Fluency in your students. There you learn to apply three kinds of assessment strategy: outcome-based, process-based, and reflection-based. You also learn to create rubrics that capture the 4D competencies. The course's two loops, Delegation-Diligence for strategic direction and Description-Discernment for iterative interaction with AI, have both been taught by the time you reach that assessment lesson.